Self-hosted sandboxes are an option in Claude Managed Agents for teams that want control over tool execution. With them, the agent's code, filesystem, and network egress never leave the team's environment. They are possible because Managed Agents decouples the "brain" (the harness that calls Claude) from the "hands" (the sandbox where code executes), so the hands can live anywhere, including inside a Virtual Private Cloud (VPC). The default is different: teams can delegate both orchestration and tool execution to Anthropic-managed cloud containers.